For presentation, spreadsheet, Word or PDF work on the Claude API, Anthropic supplies ready-made capabilities called pre-built Agent Skills, so no custom Skill has to be uploaded. A request selects one by its `skill_id` within `container.skills`, alongside the code execution tool. PowerPoint tasks use `pptx`, Excel tasks use `xlsx`, Word tasks use `docx`, and PDF tasks use `pdf`.